**Unexpected entries in the trace viewer after an upgrade**

After a routine dependency bump, Ingrid notices new entries for Claude calls cluttering the trace viewer of her museum's ticketing app. Nobody wrote code to produce them, and she would rather not have them.

They come from the Anthropic Foundry SDK for TypeScript. Version 0.6.0, released on 2026-10-14, added native OpenTelemetry tracing: when an app registers a global tracer provider, the SDK creates spans (records of single operations) with it, and requests get trace context headers from the global propagator. The feature came with two ways to disable it.

The first is an option passed to the client:

```ts
{ openTelemetry: false }
```

The second is a setting outside the code:

```sh
export ANTHROPIC_OPEN_TELEMETRY=false
```

Either one is enough. Ingrid manages the deployment rather than the codebase, so she sets `ANTHROPIC_OPEN_TELEMETRY=false`.